Out of habit from other Rust libraries, an engineer at a locksmith-dispatch service ends every builder chain with `.build()`. She drafts the settings for an agent run that way, stacking the spending limit ahead of the final call.

Session parameters for Claude Managed Agents (beta) follow a different order in the Anthropic Rust SDK, with `.build()` in the middle. The chain opens with `SessionCreateParams::builder()`, sets the two IDs through `.agent(&agent_id)` and `.environment_id(&environment_id)`, and calls `.build()`. The extra settings, `.async_tools(...)` and `.budget(...)`, come after that.

```rust
let params = SessionCreateParams::builder()
    .agent(&agent_id)
    .environment_id(&environment_id)
    .build()
    .async_tools(BetaManagedAgentsSessionAsyncToolsParams::enabled())
    .budget(BetaManagedAgentsBudget::limit(cap));
```

In this code `cap` is a `BetaMonetaryAmount` whose amount is in cents, so `"2500"` is $25.00. The budget line has to be present when the session is created, as it can't be added later.